**Am I right that Shopify's Sidekick can write ShopifyQL for a merchant who just asks in plain language?**

Yes. In Sidekick, Shopify's AI assistant for merchants, Claude translates natural-language questions into actionable insights, and that work includes converting questions into ShopifyQL queries. Anthropic's "The Enterprise AI Transformation Guide for Retail" notes that such queries previously required technical expertise. With Claude doing the conversion, the merchant supplies the question in ordinary words and does not have to write the query. The guide connects this to one of the outcomes it reports for Shopify: analytics insights are now accessible without technical expertise.